When a dog goes home, a boarding kennel's assistant should shift its notes out of the current-guests folder. The developer planned three steps: read the file, write a copy, remove the original. The Claude API's memory tool, which persists files under `/memories` through the application's own handler, does this with a single `rename` command that both renames and moves, for files and for directories:

```json
{
  "command": "rename",
  "old_path": "/memories/guests/biscuit.txt",
  "new_path": "/memories/past/biscuit.txt"
}
```

After performing the move, the handler's recommended reply is `"Successfully renamed {old_path} to {new_path}"`. Two cases need a refusal. If something already sits at `new_path`, the handler returns an error without overwriting it. If `old_path` is `/memories` itself, the handler rejects the call, since the tool description tells Claude that the root can't be renamed.